Mastering a full album takes a long time, and a music studio's booking assistant goes quiet for all of it. An engineer who starts the job and then wants liner notes drafted has to wait until the audio work finishes.

Async tools in Claude Managed Agents fit this case. They let a client run a slow custom tool, meaning a tool whose code the client itself executes, in the background and keep messaging the agent in the same session while the tool runs. The studio's client starts the mastering job when the agent calls for it, asks for the liner notes in the meantime, and sends the tool's result once it is ready. A release agent works the same way: it can be asked for a release note while a deploy is still in progress.

Managed Agents is in beta, under the header `managed-agents-2026-04-01`.